etoro's "Know better" rebrand made compliance part of how the work got made instead of a final legal pass, according to Anthropic's case study. Behind the approach was etoro's view that selling an AI-first product only works if the company also uses AI on its own work. CEO Yoni Assia said of the project: "AI didn't replace anyone. It gave etoro's marketing team better tools."